**What are these "ramp limits" Anthropic added to the Claude API?**

Ramp limits cap how fast your organization's token usage on a model can grow. Anthropic announced them in a changelog entry titled "Claude API adds ramp limits," which said that the Claude API now enforces them and described them as rolling out to Claude API organizations. The thing being limited is the speed of the increase in usage, and the limit is separate from your rate limits. A sharp jump in traffic to a model can therefore produce a 429 `rate_limit_error` even while your organization is under its rate limits.